**Advisor tool: good and weak fits at a glance**

The advisor tool (Claude API, beta) lets a lower-cost executor model get strategy from a more intelligent advisor model. It suits long-horizon agentic workloads in which most turns are mechanical and an excellent plan is crucial.

| Good fit | Weaker fit |
| --- | --- |
| Coding agents | Single-turn Q&A, which has nothing to plan |
| Computer use | Pure pass-through model pickers, where users already choose their cost and quality tradeoff |
| Multistep research pipelines | Workloads where every turn needs the advisor model's full capability |